Decentralized multi-agent systems rely on collaborative patterns, according to Anthropic's guide "Building Effective AI Agents". Their autonomous agents communicate directly in peer-to-peer fashion, negotiate roles dynamically and solve complex problems through distributed intelligence. The guide notes that these collaborative systems are sometimes termed swarm or federated architectures, names that reflect an emphasis on emergent coordination rather than imposed control.